**`Sessions.Events.StreamEvents`**

`StreamEvents` is the Go SDK method that streams a session's events in Claude Managed Agents (beta). The name departs from the Python and TypeScript method, which is `stream`; Go does not call it `Stream`. Its two siblings list and send events, and they follow plain capitalization.

| Python / TypeScript | Go |
| --- | --- |
| `client.beta.sessions.events.list` | `client.Beta.Sessions.Events.List` |
| `client.beta.sessions.events.send` | `client.Beta.Sessions.Events.Send` |
| `client.beta.sessions.events.stream` | `client.Beta.Sessions.Events.StreamEvents` |